**What market data can Claude pull from the Gemini exchange once Gemini MCP is connected?**

The Gemini MCP plugin, available in the Claude plugin marketplace, gives Claude real-time access to the public market data of the Gemini digital-asset exchange. That data covers live prices, tickers, order books, candles and trade history. It spans both spot and derivatives markets, so derivative products are included alongside spot trading. All of it arrives through a single connection, which means a user does not have to set up a separate link for each kind of data. The plugin is read-only.